The claude-for-manufacturing geometry estimate is an internal estimating aid, and it never goes to a customer. The plant generated the model it describes in order to estimate from it, so that model is not the customer's design and not a proposal, and nothing in the estimate is sent. The rule also covers `cost_down_proposals`: a cheaper way to make the part counts as an idea for the estimator, not as a change offered to the customer.